Credential precedence in the Claude API Python SDK v2 and TypeScript SDK v1 is the order a client follows when code passes no credential. The first one that is set is used:

1. `ANTHROPIC_API_KEY`
2. `ANTHROPIC_AUTH_TOKEN`
3. The profile that `ANTHROPIC_PROFILE` names
4. The workload identity federation variables
5. The active profile on disk, named by the `active_config` file, otherwise `default`

Setting both of the first two logs a warning once. A credential passed in code bypasses this list, with no lookup in the environment or on disk.